**Decision guide: which reason goes with "not tried"?**

When you run a measured latency search on a Claude API workload (many speed changes, or levers, compared on an eval), each lever ends with a status in the options table. The choices are kept, dropped, can't tell and not tried. The last of these never stands alone: it comes with a reason from a fixed list of eight.

| Situation | Reason to write |
|---|---|
| The lever doesn't fit this workload | doesn't apply here |
| The lever can't be used, confirmed on its fetched documentation page | not available |
| The current setup already uses it | already in the baseline |
| The user didn't request it | not asked for |
| It is unlikely to save much time | small expected gain |
| It costs more per task than allowed | above your cost limit |
| The money or time for measuring didn't reach it | out of budget |
| There is no eval to judge it on | needs an eval |

Two of these involve money and are easy to confuse. "Out of budget" concerns the budget for measuring, while "above your cost limit" concerns the cost per task, and the two are separate decisions.

The cost-limit reason needs extra detail. Write the lever's price in the entry. Then check where the limit came from: if the user never named one and the default is in force, add that no extra cost was agreed.

Whichever reason applies, a diff for a lever that was not tried carries the tag *proposed*.